The `user` role in Claude's OpenAI SDK compatibility layer accepts `content` as a plain string or as an array of parts. `text` parts are fully supported. `image_url` parts work through their `url` sub-field, while `detail` is ignored. `input_audio` and `file` parts make the request return a 400 error. The `name` field on the message is ignored.